About ten code migrations a year was the most Spotify could manage when every team carried them out by hand, according to Niklas Gustavsson, the company's Chief Architect and VP of Engineering. Any one of them ran for many months, since hundreds of teams repeated identical work across thousands of components. Spotify struggled to keep up with supported framework versions, and employees answering internal surveys put migrations at the top of what annoyed them. The automation that Spotify built in response to this situation is called fleet management.